A visual interface for automating workflows and managing projects was the original core product of monday.com, which launched more than a decade before August 2026. By the time claude.com profiled the company on August 20, 2026, over 250,000 companies managed their work with it, a customer base spanning small and midsize businesses as well as Fortune 500 organizations.